Reading through the sample replies drafted for a driving school's Claude chat prompt, the owner notices that each one states a fact and stops dead. Anthropic's customer support agent guide offers a pattern to borrow. In the `EXAMPLES` string of its Python car insurance example on Claude Opus 5.6, the first four replies answer the customer and finish with a follow-up question:

- Commercial insurance: "Would you like to know more about these offerings?"
- Business hours: "How else can I assist you today?"
- Car insurance: an offer of more coverage details or help with specific questions about insuring the vehicle.
- Electric car insurance: a question about which vehicle is to be insured or whether more details are wanted.

The fifth, a quote request, ends with a statement about using the quoting tool. Samples should represent the ideal interaction, so the driving school adds closing questions to its own.